A flight-rebooking assistant runs its traffic on Priority Tier. When the developer pulls a cost report for the team's Claude Console organization, the spending for that traffic is nowhere in it.

Nothing is broken. Priority Tier uses a different billing model, so the cost endpoint of the legacy Usage and Cost API (`/v1/organizations/cost_report`) leaves those costs out. The place to follow this traffic is the usage endpoint, `/v1/organizations/usage_report/messages`, which reports token consumption. Filter or group by `service_tier` and look for the value `priority`:

```bash
curl "https://api.anthropic.com/v1/organizations/usage_report/messages?\
starting_at=2025-01-01T00:00:00Z&\
ending_at=2025-01-08T00:00:00Z&\
group_by[]=service_tier&\
bucket_width=1d" \
  -H "anthropic-version: 2026-10-21" \
  -H "x-api-key: $ANTHROPIC_ADMIN_KEY"
```

Results marked `priority` show the Priority Tier usage for each day of that week. To filter instead of group, pass `service_tiers[]=priority`.